**Q: Any runnable sample of time-pressure prompting for several Claude agents working together?**

Yes. The Claude Cookbook has a recipe called "Multi-agent teams under latency pressure and budgets". It lives in the `anthropics/claude-cookbooks` repository on GitHub at `patterns/agents/latency_multi_agent.ipynb`. The notebook applies both parts of the elapsed-time technique to a team of agents: a message saying that time matters, and the elapsed time shown on every request.

One caution about the published team result: when Anthropic measured a team with this technique, its lead agent rarely started helpers. Quality needs checking as well. For a single Claude Opus 5.5 agent at `medium` effort, the two changes lowered the average DRACO research score by 4.1 points, so compare scores on your own tasks before adopting them.